**Q: I use Graphite stacked branches. `/code-review` in Claude Code only looks at the branch I'm on. How do I get it to cover the whole stack?**

That scope is intended. Claude Code 2.1.347 (December 14, 2026) changed `/code-review` so that, when you run it with no target, it reviews only the current branch of a Graphite or git-town stack. To review the entire stack, give it an explicit target:

```
/code-review origin/main...HEAD plus uncommitted changes
```

So a bare `/code-review` suits a check of the one branch you're working on, and the longer form suits a review of all of the stack. The same rule applies whether the stack is managed by Graphite or by git-town.